**I keep seeing people type @Claude in Slack. What is that called, and how would a group at an investment firm use it together?**

It's called Claude Tag. It brings Claude into Slack threads, where several people can work with it at once. Claude reads the thread, answers with the firm's data, takes on longer tasks, and posts updates back in the thread. Anthropic's guide "The AI investment firm" offers two buy-side examples. In one, engineers tag in Claude and the principal engineers involved to triage a break. In the other, an investment team works through an idea together.